**Getting a 400 on replay to Claude Haiku 5.5. System prompt, tools and user turns are unchanged. What else?**

Look at the `thinking` blocks themselves. If your storage truncated or re-wrapped their text, you are sending a modified thinking block, which is its own 400 on the Claude API, separate from edits to the surrounding conversation.

Two more paths deserve a read under preserved thinking, the check that binds each block to the conversation that produced it. One is code that reorders thinking blocks, since a reorder of already-sent blocks is rejected. The other is a retry handler that responds to a 400 by stripping the blocks and resending without recording that it did so. Store thinking blocks untouched, replay them verbatim in their original order, and record any stripping.